An evaluation script for Claude ticket routing supplies measurements, not a judgment. A Python `classify_support_request(ticket_contents, actual_intent)` function can compare Claude's predicted intent with the actual one and return the API call's token usage:

```python
correct = actual_intent.strip() == intent.strip()
return summary, intent, correct, usage
```

Those values are what is needed to measure accuracy and cost per classification. A proper evaluation still requires clearly established thresholds and benchmarks that determine what a good result is.